`Anthropic.Models.Messages` is the namespace for non-beta request and response types in the Anthropic C# SDK for the Claude API. It defines `MessageCreateParams`, `Model`, `UserMessageParam` and `AssistantMessageParam`. The block types `ContentBlock`, `TextBlock`, `ToolUseBlock` and `ToolResultBlockParam` are there too, along with `Speed`. The tool definition classes, whose names follow the pattern `Tool*`, complete the list.

```csharp
using Anthropic.Models.Messages; // non-beta request/response types
```